Finding predicate devices, finding precedents for novel devices and researching Class III approvals are three separate lookups in FDA device research, and each has its own database. The Clinical Trial Protocol skill in Anthropic's anthropics/healthcare repository maps them as follows. Predicates come from the 510(k) Database, read alongside 21 CFR 807 Subpart E. Novel device precedents come from the De Novo Database, alongside 21 CFR 860.260. Class III approvals come from the PMA Database, alongside 21 CFR 814.